Keeping a saved response from Claude in view is the job of the Bookmarks side panel. Seeing a choice before picking it is handled by option previews, which display the mockup or snippet for the highlighted option on a question card. A record of Claude's questions and the answers chosen appears afterward in a Questions row. All three were added for VS Code in Claude Code 2.1.286.